A solo developer runs a screenplay feedback app on the Claude API (`api.anthropic.com`). His own server discards each script once the notes come back, and he would like comparable handling on Anthropic's side. He doesn't know whom to ask.

The arrangement that fits is zero data retention (ZDR). It prevents customer prompts and responses from being stored at rest after the API response is returned, except where needed to comply with law or combat misuse. On the Claude API, he requests it by contacting the Anthropic sales team at claude.com/contact-sales.

ZDR is enabled per organization, so the request concerns the organization that his app uses. He should also check each feature the app relies on: standard Messages API calls to `/v1/messages` are ZDR-eligible, while the Files API and Batch API are marked "No" for Legacy ZDR, the Claude API's legacy arrangement.